Someone who wants to lead a city's community of Claude users has a route to doing so with Anthropic as a partner. The role has three parts: hosting events locally, bringing builders together, and working with Anthropic to shape the future of Claude. Anthropic offers this role through its Claude Community Ambassadors program, whose invitation reads "Build and lead the Claude community in your city."